**Q: What layout does /kb-article use when the article is about fixing something that's broken?**

That is the troubleshooting template. In Anthropic's customer-support plugin, the `/kb-article` skill uses it to diagnose and resolve a specific problem. The title describes what the user sees. The Cause part is meant to be brief and free of jargon, and the Solution part offers a primary fix as Option 1 and an alternative as Option 2.

```
# [Problem description — what the user sees]

## Symptoms
- [What the user observes]

## Cause
[Why this happens — brief, non-jargon explanation]

## Solution
### Option 1: [Primary fix]
[Steps]

### Option 2: [Alternative if Option 1 doesn't work]
[Steps]

## Prevention
[How to avoid this in the future]

## Still Having Issues?
[How to get help]
```